A program manager has just finished one successful AI project and dreads starting from zero on the next. He would like to know whether other companies turn such work into something repeatable.

Scribd, Inc. was doing that at the time of Anthropic's case study. The company had used Claude to generate metadata, the descriptive information attached to user-uploaded documents on Scribd and Slideshare. As it continued to refine and expand that use, it was developing a playbook that could be applied to other types of metadata and content enhancements. The gap that first prompted the work was primarily in descriptions. The playbook was in development, and the case study does not list its contents. It adds that Scribd, Inc. values Anthropic's commitment to continually improving Claude's capabilities.